# Review Comments: A Meeting Planner Built as an MCP App

A team proposes a meeting planner as an MCP App, meaning an interactive HTML interface that a Model Context Protocol (MCP) server returns and the host (the chat application) renders in the conversation. The proposal lists this work:

```text
1. Build a separate API so the UI can fetch data
2. Add authentication and state management for that API
3. Write direct integrations with email providers
4. Invent a message format between the UI and the host
```

**Items 1 and 2.** A standalone web app would need these, but an MCP App gets two-way data flow from existing MCP patterns. The app can call any tool on its MCP server, and the host can push fresh results to it. The app's isolation from the host is no obstacle, because tool calls travel over the secure postMessage channel.

**Item 3.** Consider delegating to the host. The app can request an outcome like "schedule this meeting", and the host then invokes capabilities and tools that the user has already connected. This is subject to user consent, so the design shouldn't treat the action as automatic. Delegation spares the team from implementing and maintaining each integration.

**Item 4.** Remove it, since a protocol already exists. App and host speak JSON-RPC in a dialect of MCP. Some requests and notifications are shared with core MCP (`tools/call`), some are similar to core ones (`ui/initialize`), and most are new methods with a `ui/` prefix. With it the planner can request tool calls, send messages, update the model's context and receive data from the host.